A headless eval hill-climbing run still leaves a round-by-round account of what happened to the Claude app being tuned. The `/claude-api hillclimb` workflow guarantees this by refreshing a record on disk each time a round ends, so it never lags behind the loop. Anyone looking for it opens `narrative.md`, where the status table sits at the very top.